**Do we have to remove PgBouncer to get out of transaction mode?**

*A colleague says leaving transaction mode before the self-hosted Claude Managed Agents 0.20.0 upgrade means ripping PgBouncer out. We have four servers on Kubernetes and would rather keep it.*

You can keep it. There are two routes: connect the servers directly to the database, or leave PgBouncer in place and change it to session mode.

Both start with capacity. In the database and in any pool, allow 58 connections for each server on Kubernetes, which is 232 for your four. On Docker Compose, the figure is 29 for each server. Requests can fail while you switch, so schedule the change for a quiet time.